When a Zoom bot has to produce its own audio and video files, or otherwise handle or store media itself, it needs the meeting's raw data. The path for that goal is a call to `StartRawRecording()` plus raw audio/video delegates, covered by the Linux `zoom-meeting-sdk` skill. The Meeting SDK Bot (Linux) guide, part of the partner-built Zoom plugin for Claude, calls this mode raw recording.